**Reuse the first token for every resume?**

*Hand-rolled Resumable Messages client on the Claude API. Plan: store the token once, resend until done. OK?*

No, each pause brings a new resumption token, and that is the one to send next. To resume in this beta, repeat the same request with the complete blocks in an assistant message and the token in `resumption`. If the turn pauses again, add the newly completed blocks and send the new token. Keep going until `stop_reason` is `end_turn`, which means the turn is finished. Expect several resuming requests when the output is large compared to `max_tokens` or the server timeout. A stopped response might also have no token, so handle that case.